**Q: The clip I want removed might be fair use, but honestly it's arguable. I figured Claude's takedown skill would draft the notice anyway and raise that in the final warning. Is that how it goes?**

It isn't. In `--send` mode, the `/ip-legal:takedown` skill from Anthropic's anthropics/claude-for-legal repository has two distinct checkpoints, which it calls gates. The fair-use gate (*Lenz*) is separate from the final one and runs earlier. If it finds that fair use is "debatable" or "likely", the draft stops and the matter is routed to attorney review, so a debatable case like yours would halt at that point. The later checkpoint is the loud gate, which in `--send` covers perjury and §512(f). In both `--send` and `--counter` modes, the loud gate runs before any final output is written.